**I've been treating every claim in the Claude Managed Agents grant as chosen by Anthropic and always present. Is that safe?**

Not for three of them. In a workload authorization grant (the short-lived JWT sent to your token endpoint; beta, available by request), the customer who runs the agents supplies these values, and each can be missing:

- `nickname`: the agent's name, cut to 64 characters.
- `scope`: the scope configured on the customer's credential, if there is one.
- `aud_tenant`: your own identifier for the customer's account, such as `acme-prod`, if the credential includes one.

Don't base authorization on `nickname`. If your server relies on `aud_tenant`, reject grants that lack it.